# Bug report: Claude API sales report saved without its opening tags

**Setup.** A nightly job asks a Claude model that supports prefilling for an XML sales report. Prefilling means that the developer writes the beginning of the `Assistant` turn and Claude carries on from there. The team adopted it because, on models that accept it, a prefill skips Claude's friendly preamble and enforces the structure that the developer started. The job sends this prefill:

```xml
<report>
    <summary>
        <metric name=
```

**Observed.** The saved file closes properly with `</report>`, yet it has no `<report>` or `<summary>` opening tag. Its first line is:

```xml
"total_revenue">$842,567.00</metric>
```

**Root cause.** The job stores only Claude's response. A model that supports prefilling continues from the last prefilled character and does not write the prefilled text a second time. Ending the prefill partway through a tag is legitimate: Claude supplied the attribute value right after `name=` and completed the rest of the report. The defect is in the job's storage step.

**Fix.** Save the prefill followed directly by the response. The joined text begins:

```xml
<report>
    <summary>
        <metric name="total_revenue">$842,567.00</metric>
```

**Follow-up ticket.** This fix lasts only while the job stays on a model that accepts prefills. Claude 4.6 and later models and Claude Mythos Preview do not support prefilling. Before a switch to any of them, the team has to remove the prefill and control the format another way: structured outputs, the feature for JSON that follows a schema, if the chosen model supports it, or formatting instructions in the system prompt.